**Serving a shoe in eight colors and fourteen sizes with commerce-agents**

A shoe sold in eight colors and fourteen sizes has more combinations than a product family can carry in Anthropic's commerce-agents, where a family holds up to about sixty variants before its details result runs past the `max_fenced_chars` cap. The fix in `docs/backends.md` is to split it: each color becomes its own family, and each of those eight families lists fourteen size variants. The general rule for oversized matrices is to serve them as one family per leading option.